Ravi maintains Envoy in front of his hospital supplier's LLM traffic. The example he found for letting staff log in from Claude Desktop with work accounts is written for LiteLLM, and he wonders whether he has to switch gateways.

He doesn't. Claude Desktop gateway single sign-on also works through Kong, Envoy, and Azure API Management. On those gateways, Ravi configures the equivalent JSON Web Token (JWT) validation policy with the same three values. For Microsoft Entra ID they are:

- JWKS URL: `https://login.microsoftonline.com/YOUR_TENANT_ID/discovery/v2.0/keys`
- Audience: `YOUR_CLIENT_ID`
- Issuer: `https://login.microsoftonline.com/YOUR_TENANT_ID/v2.0`

The placeholders are the Directory (tenant) ID and the Application (client) ID from the Entra registration. With this policy, the gateway accepts the bearer token only if the tenant issued it for this application. Ravi skips the step of creating user records, which applies only to LiteLLM.